**Q: Sandboxes live in the `cma` namespace and the servers live in `cma-server`. What in the Helm values for self-hosted Claude Managed Agents lets one talk to the other?**

That is the job of `egress.cmaServer`, set in `cma-values.yaml`, the values file for the `cma-sandboxes` chart. It opens the network path to your servers. The block names the server pods by namespace (`cma-server`) and by label (`anthropic.com/role: server`), and it gives the port, `8400`:

```yaml
egress:
  cmaServer:
    pods:
      namespace: cma-server
      matchLabels:
        anthropic.com/role: server
    port: 8400
```

It sits inside the `egress` block next to `mode`. The standard values for a `publicInternet` install and for a `closed` install carry this same `cmaServer` entry, so keep it when you replace the `egress` block to move between those modes.